After a pause of more than a day in the once-a-day 15-day read of Security posture activities, the window is measured from a saved time and not from the present. The integration takes the moment when its latest completed daily pass over the Compliance API Activity Feed began, goes back 15 days from there, and uses the result as `created_at.gte`. This works only if the integration has been saving that moment for every daily re-read that completes. The saved value is the latest recorded start.